**Letting Claude read, create, move and find files**

To have Claude in Claude Desktop search for a file by its name or its content, read what a file contains, inspect a directory structure, create new files or directories, or move and rename files, a user connects the MCP (Model Context Protocol) Filesystem Server. It runs locally and exposes these operations as tools. Explicit approval from the user is required before each one of these actions is carried out.